**Planning note: fitting a week of work into Claude Max limits**

An analyst on the Claude Max plan who regularly produces reports, spreadsheets and presentations can hand these longer, multi-step tasks to Claude, which keeps going on them in the background. Planning that work is easier with a clear picture of the plan's limits.

**The weekly boundary is fixed.** Anthropic assigns each Max account a day and time at which the weekly limit resets. Holding off on the first conversation of the week does not shift it, and neither does the date the subscription started. Each cycle brings the full weekly allowance. Settings > Usage shows the next reset time, so the analyst can check it before starting a large batch of reports.

**Three limits run side by side.** Max has a five-hour limit, a weekly limit covering all models, and a weekly limit for Fable that is separate from the all-models one. A schedule has to fit within each limit that applies to the work.

**Leave slack.** To manage capacity and ensure fair access, Anthropic may add further limits at its discretion, such as weekly and monthly caps or limits on model and feature usage. It does not guarantee uninterrupted service, so a presentation due on a deadline is better started early.

**Expect new options to arrive.** Max subscribers get priority access to Anthropic's newest models, features and products, which makes them among the first who can try these on their own tasks.